Riddles for an escape-room company come from Claude Haiku 4.5, using three tricks: a capped reasoning allowance, a reply started with the developer's own words, and extra randomness. The developer wants to know which survive a move to Claude Haiku 5.5.

None of them do. Claude Haiku 5.5 returns a 400 for `thinking: {type: "enabled", budget_tokens: N}`, for an assistant prefill (the pre-started reply), for a non-default `temperature` or `top_p`, and for any `top_k`. On API version `2026-10-21` it rejects any value of all three sampling parameters, defaults included, so all three have to be deleted there.

Staying on Claude Haiku 4.5 preserves part of the setup. That model accepts `budget_tokens` and prefill on every API version, but it takes the sampling parameters only on `2023-06-01`. Adopting the newer API version would end the randomness trick even on Claude Haiku 4.5.